**`@JsonClassDescription` and `@JsonPropertyDescription` on Java tools**

`@JsonClassDescription` supplies a tool's description, and `@JsonPropertyDescription` supplies the description of one parameter. The first goes on the input class, the second on each of its public fields. In the Claude Java SDK's tool runner (beta), the helper that executes tools automatically, that annotated class is paired with a function in a `BetaRunnableTool`, and the function runs when Claude calls the tool.

```java
@JsonClassDescription("Repeat the given text")
static class EchoText {
    @JsonPropertyDescription("Text to repeat")
    public String text;
}

BetaRunnableTool echoText = BetaRunnableTool.of(
    EchoText.class,
    input -> BetaToolResultBlockParam.Content.ofString(input.text));
```